Halfway through a long reply, a computer science student named Jonah realizes that he asked Claude Code for the wrong thing. He is using the Code tab in Claude Desktop and wants to halt the answer, see what Claude did, and move on without the mouse.

Pressing **Esc** stops Claude's response. To inspect the steps, he presses **Ctrl+O**, which cycles the view modes that set how much detail the transcript shows. Normal collapses tool calls into summaries, Thinking adds Claude's thinking, and Verbose shows every tool call, file read, and intermediate step.

When a suggested prompt appears, **Tab** or the **Right arrow** key accepts it, provided the prompt box is empty. None of these keys involve Cmd, so they match across macOS, Windows, and Linux.